Greta, a tech lead, committed a change meant to give her whole team a deployment plugin in Claude Code. A new hire cloned the repository and found the plugin missing.

Her change was an `enabledPlugins` entry in `.claude/settings.json`:

```json
{
  "enabledPlugins": {
    "deployment-tools@team-tools": true
  }
}
```

In project settings, this key turns plugins on for everyone in the repository, but it doesn't install them. Each user still installs the plugin, so the new hire has that step left to do.

The same key serves other purposes elsewhere. In user settings (`~/.claude/settings.json`) it records a person's own plugin preferences. In local settings (`.claude/settings.local.json`) it holds per-machine overrides, and that file is gitignored when Claude Code saves a setting there.